Rafael wants an agent to fix a bug in his team's project and check the result against a sample data file. So far he has pasted source code and rows of data into the opening message, which is slow and leaves out files that the agent turns out to need.

Managed Agents in the Claude API (beta) can place such material directly in the agent's workspace. The optional `resources` array of `POST /v1/sessions` mounts resources into the session's container, where the container configuration itself comes from the required `environment_id`. Three kinds of entry are supported: GitHub repositories, files and memory stores.

For his task, Rafael adds one GitHub repository entry for the project and one file entry for the sample data when he creates the session. A memory store could go into the same array as a further entry.